Service businesses lose money in scope disputes, and those disputes start with items that nobody put in writing; so argues Anthropic's Small Business plugin. To head them off, a proposal should spell out whatever a reasonable customer could take to be covered but is not, such as "Electrical service upgrades, if required by inspection". The plugin's proposal-builder skill gathers these exclusions under the heading "What's not included" and ranks that as the most valuable section in the document.